**Q: I'm brand new to MCP. Is it always "client asks, server answers", or can the two sides interact in other ways?**

There are three message patterns in the Model Context Protocol (MCP) specification 2026-07-28, and "client asks, server answers" is the first of them.

1. **Request and Response**: the client sends a request, and the server responds with a result or an error.
2. **Multi Round-Trip Requests (MRTR)**: the server needs additional client input, such as elicitation (a feature that clients provide), before it can complete a request.
3. **Subscribe and Notify**: the client subscribes to a stream of notifications from the server, and the server sends them as they occur.

All MCP implementations MUST support the message patterns, along with the base protocol and versioning.